**Creating a Zoom user through the REST API works the same way on every account, right? I was planning to copy one approach across all our customers' accounts.**

No, you shouldn't count on that. The user management doc in the rest-api skill of the partner-built Zoom plugin, part of Anthropic's knowledge-work-plugins GitHub repository, says that creating users with custCreate or as SSO (single sign-on) users varies by account settings. Its entry for the task reads "Create user (custCreate / SSO users vary by account settings)". An approach that works on one Zoom account may therefore behave differently on another. The doc does not spell out which settings make the difference.